**`limit` in List Session Threads**

`limit` is an optional query parameter of List Session Threads (`GET /v1/sessions/{session_id}/threads`), the beta Managed Agents endpoint of the Claude API that returns a session's threads. It is a number in int32 format and sets the maximum results per page. Its default is 1000, and 1000 is also the highest value allowed.

```
GET /v1/sessions/{session_id}/threads?limit=50
```

This request asks for at most 50 threads in the page.